`claude_insights_resource_access_updated` is an activity type in the Claude Compliance API feed (`GET /v1/compliance/activities`) that records a change to a member's delegated scope for Smart Reports, which are aggregate analyses of organization usage. The delegated scope is the set of directory groups, or the values of one directory attribute, that the member may run Smart Reports on. The activity is recorded when an organization admin sets or revokes the scope, or when Smart Reports itself, as a system actor, revokes it because the member left the organization.